An automated secret scan in CI does not replace a contributor's own check when adding an entry to the GitHub repository anthropics/claude-code-playground. The contributor is told to look anyway for secrets, tokens, API keys, credentials and internal email addresses, none of which may appear, and to go through screenshots and transcripts as well. This instruction comes from the repository's pre-flight checklist, the file `_template/PREFLIGHT.md`.